`gateway.config.upstream.allowed_ips` is a `values.yaml` setting of Anthropic's MCP tunnel Helm chart (Claude Platform, research preview) that relates to upstream IP validation. It matters on managed Kubernetes distributions that allocate the Service CIDR, the address range for cluster Services, outside the standard private ranges. On such a cluster, add the setting if your tunnel routes target in-cluster Services.